**Our architect wants a keep-or-replace list before we build a real service on Anthropic's orchestration mode example for the Claude API. What goes in each column?**

Keep four patterns exactly as they are. The first is the mode reminders, which are mid-conversation system messages that announce the mode, refresh it and end it. The second is standing consent, the wording in the orchestration tool's description that lets the model fan work out to parallel subagents without asking first. The third is journaling, and the fourth is the verification wave, a second round of subagents that checks the first round's results.

The replace column holds the execution substrate around those patterns. A production harness typically adds sandboxed orchestration scripts, durable journaling in place of the local JSON file, and session-wide budget enforcement.